**Unlimited versus disabled usage credits**

A member of a Claude Enterprise organization who has no cap on usage credit spending is represented by `null`. A member whose usage credits are switched off is represented by the string `"0"`. Code that treats the two as equivalent would confuse an unlimited member with a disabled one. Both values appear in the `amount` field of a spend limit in the Claude Enterprise Admin API, which is a public beta for Enterprise plans that have usage credits enabled.